**Pairing session: why a Claude Files API lookup stopped at twenty files**

*Two engineers look at a Python script that searches a workspace for 45 known uploads.*

```python
client = anthropic.Anthropic()
files = client.files.list()
```

**Ines:** We uploaded hundreds of files, and the ones I need aren't in this result.

**Kofi:** That call returns page one only, sorted newest first, so older uploads sit further back. The page size comes from `limit`, which defaults to 20 and goes up to 1,000.

**Ines:** How would I reach page two?

**Kofi:** The response carries a cursor called `next_page`. Send it back as the `page` parameter and you get the next batch. The SDK also has auto-pagination helpers for that.

**Ines:** Scanning everything seems wasteful when I already have the 45 IDs.

**Kofi:** Then don't page at all. Pass them to the list endpoint as `ids[]` query parameters. The cap is 100 IDs, so yours fit in one request.

**Ines:** Should I set `limit` to 45 so that nothing gets cut off?

**Kofi:** No, `ids[]` can't be combined with `limit`, and it can't be combined with `page` either. You get a single page every time, and `next_page` is `null`.

**Ines:** My plan was to catch an exception when an ID is bad.

**Kofi:** The API won't return an error for that. If an ID doesn't match a file in your workspace, it is simply missing from `data`. Check the returned IDs against your 45, and whatever is left over is what the API couldn't find.